A people-operations lead at a software firm is eliminating a position and wonders whether to offer a payout, how much, and whether to ask the employee to sign away claims. Step 4 of the termination-review skill, from the employment-legal plugin in Anthropic's claude-for-legal repository, deals with severance and release. Claude checks the standard severance practice recorded in the plugin's configuration file:

```
~/.claude/plugins/config/claude-for-legal/employment-legal/CLAUDE.md
```

It then works through whether severance is being offered, whether it is set per formula or is discretionary, and whether a release (the employee's waiver of claims) is required. The skill says a release is usually required when severance is paid, because the severance is the consideration, meaning what the employee receives in exchange for signing. The lead gets these answers as a draft for attorney review.